In a subtitle-translation workbench, the config file has two profiles: "translator" for the chat and "summarizer", with another model, its own prompt, no glossary tool and thinking removed. The developer plans to reuse the second profile when the Claude API condenses a long film session.

For on-demand compaction (beta `compact-2026-09-04`), where the server turns earlier messages into a signed `compaction` block, that second profile should go. The compaction request runs on the conversation's model and under the conversation's own `system`, `tools` and `thinking` settings. It adds the `compaction` field and a `max_tokens` large enough for a summary, with 16,000 or more recommended:

```json
"max_tokens": 16000,
"compaction": {"type": "summarize"}
```

The practical recipe is to start from a request that the translator profile already sent, keep its `messages`, and add those fields plus the beta header.